A used bookshop has been collecting email addresses at the register for a long time. The owner, Callum, suspects that many of those people never open anything and that plenty of records are incomplete, but he does not know where tidying should begin.

One slash command in the ActiveCampaign plugin for Claude addresses this:

```
/audience-health
```

The command analyzes three things: contact list health, engagement levels and data quality. It pairs that analysis with cleanup recommendations. For Callum, engagement levels speak to his worry about silent subscribers, data quality speaks to the incomplete records, and the recommendations give him a place to start. `/audience-health` is one of five slash commands that the plugin includes.